Query comprehension accuracy, topic adherence and escalation accuracy share a 95 percent benchmark for a Claude customer support chatbot. Comprehension is judged on a sample of conversations, checking Claude's reading of customer intent, critical next steps and what successful resolution looks like, with a goal of 95 percent or higher. Topic adherence aims for 95 percent of responses to relate directly to the topic, such as car insurance, or to the customer's specific query. Escalation accuracy, also 95 percent or higher, compares conversations correctly escalated to a human with those that should have been escalated but weren't.